Large model files take a while to arrive, so a 3D-printing shop's agent is often two actions further along before the file it requested has landed. The developer wants Claude to connect the finished file with the click that asked for it.

The browser use tool (`browser_toolset_20260801`) handles this through `state_changes`, a list inside the `browser_state` block your application returns. You assign each transfer a `download_id`, such as `"dl-1"`, and reuse it across results to tie the events together. Each event goes on the result of the call during which it occurred.

Downloads run asynchronously and can span several results, which is why there are three event types:

- `download_started` when the transfer begins
- `download_completed` when it finishes
- `download_failed` when it fails or is canceled

An event that happens during a failed call waits for the next successful result.